**Attaching your own labels**

Jonas works on a podcast-editing tool built on the Claude API. He wants each registered customer to carry a few labels that only matter to his team, such as the subscription tier and the sign-up campaign. His first idea was to squeeze them into the customer's name.

The optional `metadata` parameter of `POST /v1/user_profiles` is the place for them. It attaches free-form key-value data to the user profile, which is the Claude API's record of a customer the platform serves.

```json
{
  "name": "Lena Ortiz",
  "metadata": { "tier": "studio", "campaign": "spring", "seats": "3" }
}
```

The map holds at most 16 keys. Keys can be up to 64 characters and values up to 512 characters. Values must be non-empty strings, so Jonas writes the seat count as `"3"` and leaves out any label that has no value.